For more sophisticated app creation, users of the Base44 app builder were given access to Opus 4.5, a step that followed the selection of Claude Sonnet as the platform's default. Design reasoning and code logic were the areas where the Base44 team judged that Claude performed better for its needs. In Anthropic's case study, the team said this "improved the quality and reliability of user-facing features."